**I already use compaction and tool-result clearing. Doesn't that mean my agent will remember yesterday's work when I start it again today?**

It won't. Compaction (summarizing the conversation so it can continue) and tool-result clearing (dropping old, re-fetchable tool outputs) both act only on the context window that exists right now. A new session begins with an empty window, so there is nothing for either one to summarize or trim, and nothing from yesterday comes along. When information has to carry over between sessions, use the Claude API memory tool, `memory_20250818`. Claude writes its findings to files that persist, and a later session can read them first and build on them instead of rediscovering everything. Your application implements the storage for those files.